**Q: My key has `read:org_audit` but not `read:compliance_activities` or `read:compliance_org_data`. Should I expect 403s from the Compliance API?**

Not on reads. `read:org_audit` is a read-only audit scope, and it covers every Compliance API read endpoint. For the Activity Feed (`GET /v1/compliance/activities`), it stands in for `read:compliance_activities`. For the organization-data endpoints, such as organizations, roles, groups and effective settings, it stands in for `read:compliance_org_data`. You can see this in scope errors on read endpoints, where `read:org_audit` appears as an alternative in the `Needed one of:` list.

Deletes are a separate matter. The audit scope is read-only, and a delete endpoint names the scope it requires after the label `Needed:` in its 403 message.